`202` is as good a result as `200` when you verify a Claude Enterprise MCP tunnel. Either value in the `status` field, which reports your MCP server's response in the `mcp-proxy` log, means the tunnel works. One condition applies to both: the `request completed` line has to be from the time of the member's test request, so a success logged for an earlier call doesn't count.